Running an agent on a clock in Claude Managed Agents takes a cron expression and a timezone, sent to `POST /v1/deployments`. To check the result, a manual `/run` call is used as the test, and the method flag is written out explicitly:

```
-X POST
```

These details come from the CLAUDE.md project file for the `launch-your-agent` Claude Code skill (anthropics/launch-your-agent repository), which describes the feature as native to the platform and calls it scheduled deployments.